`redo-analytics` is one of two skills in the Redo plugin on the Claude marketplace. According to the plugin's listing, it is meant for use when a Redo merchant asks for numbers about their store. The examples given are return rates, refunds, exchanges, top returned products, trends over time and a custom report. It also applies when the merchant wants to save, schedule or export.